Noor, a freelance web developer, copied a friend's shell profile onto her new laptop. Since then, several Claude Code commands that she used on the old machine have been missing, although the version is the same.

Some Claude Code features are switched on by feature flags that it fetches from Anthropic. When that fetch is skipped, the flag-gated features aren't available. One reason for skipping is an environment variable set to a value that turns fetching off. The four to look for are `CLAUDE_CODE_DISABLE_FEATURE_FLAGS`, `DISABLE_TELEMETRY`, `DO_NOT_TRACK` and `CLAUDE_CODE_DISABLE_NONESSENTIAL_TRAFFIC`.

Noor can print each one in her shell:

```bash
echo $DO_NOT_TRACK
```

She should also check the `env` key of her `settings.json`. Removing a variable from that file takes effect the next time she launches `claude`.